"Step 5, one failing test" is where a fresh session picked up a migration with nothing but the files on disk to guide it. The interruption came on 2026-06-11, when a workstation security policy concerning freshly built binaries forced the repository to move in the middle of Run 2, a C → Rust test of Anthropic's Claude Code Migration Kit. The resumption point was correct. Because the conditions were tougher than intended, the kit's run notes count the episode as proof of what they call the resume thesis.